**Q: I'm about to build something with a ton of undecided design questions. How did the Claude Code team handle that with an artifact?**

One engineer on the team, facing many open design choices, asked Claude to put every design decision on one artifact before building began. Kevin Martin's December 16, 2026 article on the team's use of Artifacts says each decision had a description, a diagram, an example, and Claude's recommendation with supporting evidence. The next morning the engineer submitted their picks, overruling Claude on a couple, and Claude started building in the repo. The artifact had done its job by then, but the engineer liked the format enough to have Claude save it as a skill they could rerun later.